Hannah builds internal tools for a travel agency in Java. Her Spring AI application connects to a server that offers a dozen tools, and she has started writing a small wrapper class for each so that the chat layer can see them.

Those wrappers are unnecessary with Spring AI's client starter for the Model Context Protocol (MCP), `spring-ai-starter-mcp-client`. Its tool callback mechanism automatically registers all MCP tools as Spring AI tools. One property controls it:

```properties
spring.ai.mcp.client.toolcallback.enabled=true
```

The mechanism is enabled by default, so Hannah gets the registration without setting anything. The Java Brave Search chatbot example still states the value explicitly in `application.yml`, as `toolcallback` with `enabled: true` under `spring.ai.mcp.client`, and she can do the same to make the choice visible.